**Which Common Room destinations need a sender or owner?**

No sender is given for a HubSpot workflow, and Zoom Engage uses the seller unless told otherwise. Enrolling contacts in Gong, Salesloft, Outreach, Nooks, Groove, HubSpot or Apollo does require one. For a Salesloft AI email task, the required person is the Salesloft user whose queue receives it, and exporting people to Outreach or Salesloft with export_to_crm calls for the Outreach mailbox or Salesloft user who becomes their owner. These requirements are listed in the Common Room plugin's contact-actions skill.